**Q: Beyond pass or fail, what does Cresta score when it tests Conductor?**

A: Finishing a build task, such as building a new agent or performing root cause analysis, is not the only bar for Conductor, Cresta's agent builder. Cresta evaluates four dimensions, each answering its own question:

- **Outcome:** Did Conductor produce the requested, usable artifact?
- **Execution path:** Did it use the appropriate tools and required context?
- **Quality:** How does the result compare with a curated reference?
- **Resource use:** How much time and model usage did the task require?

Together they cover the result, how Conductor got there, and what it used along the way.